**Question: Which models' thinking can Claude Opus 5.6 read?**

Just need the list, plus how it compares with Claude Opus 5.5.

**Answer:** Claude Opus 5.6 reads thinking blocks, the reasoning that a model returns and that you send back in the conversation history, from Claude Sonnet 5.6, Claude Fable 5.2, and Claude Mythos 5.2. Claude Opus 5.5 can't read blocks from those three. A conversation keeps its reasoning when it moves to Claude Opus 5.6 from any of them, and also when it moves from Claude Opus 5.5. The opposite direction behaves differently: Claude Opus 5.6's own blocks don't carry over, so the API drops them from requests to other models.